**When the place you name is too wide**

Gwen coordinates volunteers for a hospital auxiliary. She asked Claude for "organizations in the Northeast" to find placement partners, and the list wasn't useful for anyone's commute.

The trouble is the location. Searches through the Candid connector, the beta integration that gives paid Claude plans access to Candid's 1.9M+ nonprofits and foundations, work best with specific places. A phrase like "organizations in the Northeast" is too broad.

Two phrasings show the right level of detail:

- "nonprofits in Brooklyn, New York"
- "foundations serving rural Montana communities"

The first names a borough and state. The second names a state and the kind of community served. Gwen should rewrite her request around the city and state where her volunteers live and ask again.